`httpErrorMessage` turns upstream HTTP statuses into recovery advice in the mcp-builder skill's example for MCP (Model Context Protocol) TypeScript SDK v2, from Anthropic's anthropics/skills repository. The wording matters because an error thrown in a tool handler reaches the model as the tool result's text.

```typescript
function httpErrorMessage(status: number): string {
  switch (status) {
    case 401:
      return "The Example API rejected the API key. Check that EXAMPLE_API_KEY is valid.";
    case 403:
      return "Permission denied: this API key cannot access that resource.";
    case 404:
      return "Not found. Check the ID; example_search_users returns valid user IDs.";
    case 429:
      return "Rate limit exceeded. Wait a minute before making more requests.";
    default:
      return `The Example API returned HTTP ${status}.`;
  }
}
```